A lab technician showed Claude how he prepares a weekly chart, and a few days later he wants to replay the footage to check which menu he used. There is no footage to replay. When someone records a skill in Cowork in Claude for Mac (Pro, Max, Ultra, and Team plans), Claude reviews the recording to build the skill, and the video and audio aren't retained.

What is saved afterward is a set of screenshots from the session. He can view them by opening the Cowork task and expanding the Recorded demonstration step. Those screenshots live in the Cowork task, so deleting the task removes them. If he expects to look at them again, he should leave that task in place when he clears out old ones.